**Making sure a former draft gets scanned by Claude Security**

Draft pull requests pass without being scanned, which means the scan has to fire at the moment a draft is marked ready. That is the job of the `ready_for_review` trigger type, which should not be removed from the list below. With the permissions `actions: read`, `contents: read` and `pull-requests: write`, this trigger forms the top of the Claude Security plugin's sample pull request workflow for GitHub Actions, saved as `.github/workflows/claude-security.yml`.

```yaml
types: [opened, synchronize, reopened, ready_for_review, edited]
```